Group sharing for Claude projects lets a user share a project with a whole group rather than adding each member individually. It requires an Enterprise plan and is currently in beta. Access follows group membership, so people who join the group later get access automatically, and people who leave lose it unless they have access another way. Deleting a group removes its access to any projects that were shared with it.